**Still pinned to `claude-opus-4-5-20251101`. Too old for SDK spans?**

*I've been burned before by features that need the newest model. Do we have to upgrade first?*

No upgrade of the model is needed. OpenTelemetry tracing in the Anthropic SDK is available on every Claude model, so `claude-opus-4-5-20251101` qualifies just as `claude-opus-5-6` does. The thing to update is the SDK itself. In Python:

```bash
pip install --upgrade anthropic
```

Availability varies by platform and API, not by model. The Messages API is listed with all models on every supported platform. Managed Agents is listed with all models on the Claude API, Claude Platform on AWS, and Claude Models on Google Cloud (Anthropic managed), and it isn't listed for the other platforms.